`anthropic.MessageBatchNewParamsRequestParams` is the type of the `Params` field on each request in a Claude Message Batches API batch when using the Anthropic Go SDK. It is a separate type from `anthropic.MessageNewParams`, although most fields are shared, including `Model`, `MaxTokens` and `Messages`.

```go
Params: anthropic.MessageBatchNewParamsRequestParams{
    Model:     "claude-opus-5-6",
    MaxTokens: 16000,
    Messages: []anthropic.MessageParam{
        anthropic.NewUserMessage(anthropic.NewTextBlock("Summarize climate change impacts")),
    },
},
```